**`claude-sonnet-5-6`: role and price**

`claude-sonnet-5-6` is the Claude Sonnet model suited to high-volume production workloads on the Claude API. Its price is $2.00 per 1M input tokens and $10.00 per 1M output tokens. Both figures are half those of `claude-opus-5-6`, which costs $4.00 and $20.00. This Anthropic Python SDK call selects it:

```python
standard_response = client.messages.create(
    model="claude-sonnet-5-6",  # $2.00/$10.00 per 1M tokens
    max_tokens=16000,
    messages=[{"role": "user", "content": "Summarize this document"}]
)
```